**sed/grep versus `yq` for parsing plugin settings**

The plugin-settings parsing guide in the plugin-dev toolkit for Claude Code compares two ways of reading the YAML frontmatter of `.claude/plugin-name.local.md` files. Its recommendation reads: "Use sed/grep for simple fields, yq for complex structures." In favor of `yq` it lists proper YAML parsing, handling of complex structures, and better list and object support. Against it, `yq` must be installed, adds a dependency, and may not be available on all systems.